A validation error on a Claude API request that caches tool results or documents can come from cache control set on a nested block. Inside `tool_result.content` or `document.source.content`, only the last block is tolerated, and there the API moves the setting up to the parent block for backward compatibility. Every earlier block is rejected. The fix follows the rule in force since May 1, 2025: put cache control on the parent `content` block of `tool_result` or `document.source`.